**We track a handful of rival channels by hand every week. Does the Windsor.ai plugin for Claude have a shortcut for side-by-side comparisons, and what would it compare?**

The Windsor.ai for YouTube & Video plugin has a command for this:

```
/competitor-channels
```

It compares public YouTube channels that you follow in Windsor.ai, competitors being one example. The comparison covers three things: subscribers, total views, and the videos those channels published recently. The channels need to be public and followed in Windsor.ai; the plugin's `video-get-started` component includes following public YouTube channels as part of setup.